A Go worker that sends requests faster than the Claude API allows should wait and then try again. It needs a way to detect that condition, and the Go SDK provides it on the unwrapped `*anthropic.Error`, the type used for all non-2xx responses: the value 429 in `StatusCode`. One warning applies, since a monthly spend cap also produces a 429, and retrying does not apply to that case.

```go
switch apierr.StatusCode {
case 429:
    // back off and retry
}
```